While reviewing a remote MCP deployment, a security engineer named Dmitri writes down three questions: how servers should check where a request comes from, how both sides should prove themselves with certificates, and how a credential travels on the wire. He wants to raise each with the right MCP group.

The MCP Transports Working Group has transport security in scope, defined as binding and envelope security requirements such as Origin validation, TLS, mTLS and certificate handling. It handles these in coordination with the Security IG. Dmitri's first two questions, about Origin validation and mTLS, go under that heading.

His third question is credential carriage, which the Transports group coordinates with the Auth IG instead. He can bring it to Transports as long as it concerns how a binding carries the credential; authorization mechanics themselves remain with the Auth IG.